For a directory that Claude Code needs during one session only, use the `--add-dir` flag or the `/add-dir` command. The settings-file counterpart, which works alongside them, is `permissions.additionalDirectories`. All four settings files accept it, with two conditions. If the entry sits in a project's `.claude/settings.json`, it stays inactive until the workspace trust dialog for that folder is accepted, just as `allow` rules do. And the sandbox write access granted by project and local entries is limited.